**I'm writing a parser for the Claude API's Get User Profile response. What keys should I expect at the top level?**

The example 200 response for `GET /v1/user_profiles/{user_profile_id}`, an endpoint in the beta part of the Claude API reference, has twelve top-level keys: `id`, `access_type`, `created_at`, `enforcement_actions`, `enforcement_status`, `external_user_details`, `metadata`, `name`, `policy_attestations`, `programs`, `type` and `updated_at`.

In that example, `external_user_details` and `programs` are nested objects with their own keys, `metadata` and `policy_attestations` are empty objects, and `enforcement_actions` is an empty array. The other seven hold strings, such as `"Example User"` for `name`. The list describes the example, and the object it illustrates is called `BetaUserProfile`.